Once a customer says they would like a price for car insurance, Claude in Anthropic's example support chat starts gathering details. The questions are aimed at finding the appropriate quote, and they adapt to the customer's answers as the exchange goes on. With the necessary information collected, Claude's next move is tool use: it requests the quote generation API tool and sends the customer's information with that request.